**My policy linter pairs every `aws-external-anthropic` action with an HTTP route, and a few come up empty. Is my data incomplete?**

Not if they are these four Claude Platform on AWS IAM actions, which have no public API route:

- `CallWithBearerToken` permits authenticating with an API key instead of AWS SigV4.
- `AssumeConsole` permits opening the Claude Console through the AWS Console federation flow.
- `ListAccountRateLimitIncreaseRequests` authorizes seeing the **Request higher limits** button on the Claude Console **Rate limits** page.
- `CreateAccountRateLimitIncreaseRequest` authorizes sending a request from that page.

The two rate limit increase request actions are absent from the route-to-action mapping tables precisely because no public route exists for them. Treat all four as expected exceptions in your linter.